**`sslmode=verify-full` compared with `require_auth=scram-sha-256`**

`sslmode=verify-full` and `require_auth=scram-sha-256` are alternatives, and each password-bearing database connection string for self-hosted Claude Managed Agents 0.20.0 should have one of them. Without either, an impostor host can collect the database password. They differ in prerequisites: `require_auth=scram-sha-256` works only if the database and any pooler support SCRAM authentication. The connection string that the Compose stack supplies for itself can stay as it is.